A greenhouse controller exposes its settings through a single web panel, and the agent operating it has no reason to load other pages. The developer considered deleting the driver's navigation method, but another project shares that class.

The SDK browser toolset on Claude Platform, in beta for Python and TypeScript, lets each driver instance switch members on or off. A member is one browser action, such as `navigate`. Pass `configs` to the constructor, keyed by member name with an `enabled` boolean, and list only the members you change. `MyBrowser` below is your driver class.

```python
browser = MyBrowser(backend, configs={"navigate": {"enabled": False}})
```

In TypeScript, `configs` goes inside the options object:

```typescript
const browser = new MyBrowser(backend, {
  configs: { navigate: { enabled: false } }
});
```

The SDK refuses calls to a disabled member before your code runs. Enabling a member that the class doesn't implement is a configuration error, unless the class overrides `execute`.